Marisol buys green coffee for a small roastery and is planning a sourcing trip through farms in Guatemala, Honduras, El Salvador and Costa Rica, finishing with meetings in Panama. She usually turns her tasting notes into supplier emails with an AI assistant, and she has started pre-writing templates at home in case it is unavailable on the road.

Every stop on her route is a location where Claude can be accessed. Claude's supported locations in Central America are Belize, Costa Rica, El Salvador, Guatemala, Honduras and Panama. If she adds a country to the itinerary, she should look it up by name in the Claude Help Center article "Where can I access Claude?", because support is listed country by country and not for the region as a whole.